When a user asks to set up, connect or configure Instagram in Claude, three kinds of help are available: an explanation of how to link the account through the plugin's connector, a check of whether that link is in place, and coverage of disconnecting. In the Instagram plugin for Claude, these jobs belong to the component named `configure`.